**Q: I assumed the session tool runner is a drop-in for the full self-hosted worker and keeps my work item alive too. Correct?**

That assumption is wrong on the keep-alive part. In the Anthropic Python SDK, `client.beta.sessions.events.tool_runner(...)` sends no heartbeats for the work item. The worker, `client.beta.environments.work.worker(...)`, is the piece that does.

The session tool runner has a narrower role. For each call a managed agent's session is waiting on, it runs the matching tool, posts the result, and yields a `DispatchedToolCall` object describing that call. Use it directly when you want to observe every call, or when you want to wire up the workdir and the poller for your self-hosted environment yourself. It is a beta, async-only API, so you consume it with `async for` on an `AsyncAnthropic` client.